**Q: Two housekeeping questions about hookify. Should the rule files go into git with the rest of my project? And how do I turn off a rule I'm tired of?**

Keep them out of git. The hookify plugin's help says rules belong in `.claude/hookify.*.local.md` files and that these should be git-ignored, so add them to `.gitignore` if needed.

There are two ways to disable a rule through its file. You can set `enabled: false` in the frontmatter, the YAML block at the top of the rule file, which leaves the file in place. You can also delete the file. A disabled rule's frontmatter looks like this:

```markdown
---
name: warn-console-log
enabled: false
event: file
pattern: console\.log\(
---
```